"It just failed" is all that a teammate reports after installing the link between Claude and a bakery chain's recipe-costing server. Someone has to find the real reason.

The setup component of an MCP tunnel in Claude Enterprise logs `init failed` together with the cause. If a status such as 401 follows `registering certificate`, that status determines the fix. A Helm install named `mcp-tunnel` shows the log with this command, and an install with another name substitutes its own:

```bash
kubectl -n mcp-tunnel logs job/mcp-tunnel-setup
```

On Docker Compose, the log still uses the Helm chart's names, so translate them:

* `tunnel.id` is `TUNNEL_ID` in `.env`.
* `tunnel.domain` is `TUNNEL_DOMAIN` in `.env`.
* Each key of the `mcp-tunnel` Secret is a file in `data/`.

Correct the cause and run setup again, unless the fix for that error gives another step.